**Turning a skill on for everyone in an organization**

To give every member of an organization the same Claude skill without each person enabling it, an admin provisions the skill centrally. All users then find it switched on by default, though anyone who prefers can toggle that particular skill off. This option, available to admins on the Claude Team and Enterprise plans since Anthropic's December 18, 2025 announcement, is found in Admin Settings. A skill here means a repeatable workflow that Claude has been taught.